In Managed Agents on Claude Platform, models newer than Claude 4.5 run with adaptive thinking. They do not get manual thinking, also called extended thinking, the legacy mode that works from a token budget (`budget_tokens` on the Messages API). Only Claude 4.5 models receive manual thinking from Managed Agents, with a fixed budget that the developer can't change. To influence depth and cost for an agent on a newer model, set effort on the agent's model.